Around 60 hours of work is what Shahboz Ibragimov of Anthropic's Japan team estimated, on October 16, 2026, that his agents saved him. His method was to take the weekly log of completed tasks and value each one at the time he would have needed to do it by hand. The recovered time went to customer conversations, outbound strategy, cross-functional projects and assisting teammates with fleets of their own, which he described as work agents can't effectively do yet. The agents behind the number are his Nakama fleet on Claude Managed Agents.